**Decision guide: Unified Claude and the December 1, 2026 default on Team plans**

Anthropic has made Unified Claude generally available on Claude Team plans. The feature puts chat and Claude Cowork into one conversation. An admin who is deciding what to do about it has three courses.

| Course | Admin action | Result |
|---|---|---|
| Adopt early | Turn the setting on | Members get Unified Claude before the default date |
| Wait | Do nothing | The setting turns on by default on December 1, 2026 |
| Opt out of the default | Select Keep disabled before December 1, 2026 | The setting does not turn on by default on that date |

The setting in question is called Chat and Cowork unified.

**What kind of work will members do?** A seat allowance is the usage that a member's seat covers. Anthropic warns that tasks which run code or work with files can use more of that allowance than a quick chat does.

**Has the organization turned on usage credits?** If it has, work that goes past a member's seat allowance is billed at standard rates.

**Is a spend limit in place?** That billing continues up to any organization-wide spend limit that has been set in Organization settings > Usage. Some organizations also have per-member limits available.

An admin whose organization has usage credits on, and whose members expect to run code or work with files, can review the Usage settings before December 1, 2026, and then pick one of the three courses.